**Pairing logic for liquid handler transfers**

The pairing logic in the field classification guide of the instrument-data-to-allotrope skill (Bio-Research plugin) turns liquid handler operations into Allotrope Simple Model (ASM) measurements in five steps:

1. Match aspirate and dispense operations by probe number.
2. Create one measurement per matched pair.
3. Use `source_*` fields for the aspirate location.
4. Use `destination_*` fields for the dispense location.
5. Include both `aspiration volume` and `transfer volume`.

```json
"aspiration volume": {"value": 26, "unit": "μL"},
"transfer volume": {"value": 26, "unit": "μL"}
```